**Q: Total beginner here. I want my script to say something to Claude and get a conversational reply. There are lots of endpoints listed and I can't tell which is the basic one.**

You want the Messages API. It is the part of the Claude API that sends messages to Claude for conversational interactions, and you reach it with `POST /v1/messages` on `https://api.anthropic.com`.

Two endpoints have similar paths but different jobs. `POST /v1/messages/count_tokens` counts the tokens in a message before you send it, and `POST /v1/messages/batches` handles large volumes of Messages requests asynchronously. For talking to Claude, the plain `/v1/messages` path is the one to call.